The risk assessment skill (Skill 2) in Anthropic's bio-research plugin opens its list of key principles with three rules for scientists. "Try to Convince Yourself You're Wrong" sets critical evaluation, not confirmation bias, as the goal. "Ignore Everything But Key Risk Points" warns against distraction by easy tasks, since the high-risk assumptions aren't going away. "Early and Often" calls for designing go/no-go experiments, which test an assumption and signal whether to continue, pivot or stop, at the earliest feasible moment.